**Code review: the last cell of a traced Managed Agents notebook (Python SDK)**

The notebook under review traces a Claude Managed Agents session with the Claude SDK's OpenTelemetry spans, which are in beta. Its author plans to run it again tomorrow against the same agent. The final cell reads as follows, where `BETAS` is the value passed as `betas` to the beta calls and `provider` is the registered tracer provider:

```python
client.beta.sessions.archive(session.id, betas=BETAS)
client.beta.agents.archive(agent.id, betas=BETAS)
client.beta.environments.archive(environment.id, betas=BETAS)
provider.shutdown()
```

**Comment 1, on the archive calls.** These three calls are the correct way to clean up the session, the agent and the environment. Archiving is permanent, however, which conflicts with tomorrow's plan. To keep the agent and environment for reuse, do not archive them.

**Comment 2, on `provider.shutdown()`.** Shutting down on exit is right, since it flushes the OTLP batch processor when one was added and the last batch of spans gets out. The side effect is that tracing ends for this kernel. Please add a note that the kernel needs a restart before earlier cells are run again.

**Comment 3, on the alert described in the pull request.** The proposed rule fires on any span whose status is not `OK`. It would fire on every `anthropic.sessions.events.stream` span, because an event stream has no natural end and closing it counts as a cancel, which leaves the status `UNSET`. That status is normal on stream and event-stream spans. Replace the rule with two alerts, one on `ERROR` status and one on `anthropic.message.stop_reason=max_tokens`.